Two rewrites are available when an upgrade of the `anthropic` Python SDK from 0.x to 1.x reaches a `client.beta.messages.create()` call that requests structured output through an `output_format` dict. The usually better one skips the schema dict and gives the Pydantic class, here `Order`, to the parsing helper:

```python
client.beta.messages.parse(..., output_format=Order)
```

The other stays on `create()` and wraps the same dict one level deeper, in the `output_config` parameter:

```python
client.beta.messages.create(
    ...,
    output_config={"format": {"type": "json_schema", "schema": Order.model_json_schema()}},
)
```

Leaving the dict in `output_format` on `create()` breaks under 1.x.